Task budgets, a beta feature of the Claude API that sets an advisory token allowance for an agentic loop, work best in workflows where the model makes multiple tool calls and decisions before it finalizes output and waits for a human. On a supported model such as claude-opus-5-6, they suit three needs: self-regulated token spend on long-horizon tasks, a predictable per-task cost or latency ceiling, and a graceful ending in which Claude summarizes findings or reports progress rather than cutting off mid-action.